**Worked example: from a site visit to a proposal out for signature**

Anthropic's example for the `/proposal-builder` workflow in Claude for Small Business starts with an owner who has just walked a job site.

*Input.* On the way back to the office, the owner records a two-minute voice memo. The workflow needs material first: an attached memo, photos, or RFP (request for proposal), or a call transcript that the owner pulls in.

*Request.* The owner writes "turn this into a proposal" or types `/proposal-builder`.

*Output.* A branded proposal is waiting by the time the owner sits down, with prices drawn from past jobs. The owner makes edits, and approval is what sends it out for signature.

*Tools.* The workflow works with 17 connectors, the links between Claude and outside apps: Apollo, Atlassian Confluence, Canva, Docusign, Google Drive, Microsoft 365, MYOB, NetSuite, Notion, PayPal, Intuit QuickBooks, Square, Stripe, Trello, Xero, Zoho Books, and Zoom.

*Variation.* The owner can upload the memo, the photos, and a past proposal to act as a template. Claude builds and prices from those files, and in this case the owner sends the document for signature personally.

Several of these tools also appear in partner statements published with Anthropic's announcement. The statement on Zoom and Bonsai says that Zoom captures what was said on a call and Bonsai turns it into the work, ready for the owner's OK. The statement on Jira, Confluence, Loom, and Trello says that Claude and the Atlassian connector plan the week, track the campaign, and convert tasks that owners repeat into workflows they do not have to rebuild.